Dana, a sales analyst, had just used Claude to search Jira for open issues on a client's account. She then asked it to create a ticket, and Claude replied, "I don't have a tool for that." She messaged IT to report that the Jira link was broken.

Nothing was broken. Her company is on a Claude Enterprise plan, and her custom role uses per-tool connector permissions: the Jira connector is set to "Custom," its `search_issues` tool is at "Needs approval," and every other Jira tool is "Blocked." Claude only sees the tools that were granted, so a request that needs a blocked tool gets that reply rather than an error. If Dana should be able to create tickets, an admin can open the role in Organization settings > Roles, go to the Connectors tab and change the relevant tool from "Blocked" to "Needs approval" or "Always allow."